When an organization wants Claude Code cloud sessions to execute inside its own network, on compute that it operates, the feature to set up is a self-hosted environment. Anthropic's infrastructure is the default home for a cloud session, meaning one that runs away from the developer's machine, and self-hosting changes where that execution happens. What developers see and do stays the same, except for the listed limitations and known issues. Only Team and Enterprise organizations can use self-hosted environments, which are a public beta that starts disabled.